Catching up on recent Slack activity from Claude Code depends on whether one channel or several are involved, and the Slack plugin has a command for each case. For multiple channels at once, the user lists them separated by commas and gets a digest with:

```
/slack:channel-digest <channel1, channel2, ...>
```

When only a single channel matters, its name is passed to the command that summarizes it:

```
/slack:summarize-channel <channel-name>
```